**We're an agency with a bunch of clients. I assumed Adspirer Marketing Analytics & Attribution only handles a single brand's account. Am I wrong?**

That assumption is mistaken. The Claude marketplace listing says that Adspirer Marketing Analytics & Attribution is built for agencies as well as in-house teams. It supports reporting across multiple accounts and multiple marketplaces, and it offers client reporting across your whole book of clients. You can also switch between brands and accounts within the conversation. An agency could therefore ask about one client's performance and then move to another client's account while still chatting. The plugin remains read-only throughout and cannot create, modify, pause or spend anything.